Ingrid, IT lead at a translation agency on the Vertex AI direct path of Claude for M365, is replacing a Google OAuth secret that had been stored in Entra extension attributes. Her bootstrap endpoint, the service that returns per-user configuration, now serves the new value, but connected translators still hold the old one.

A bootstrap endpoint does not update a Vertex AI connection, so she works in sequence. She keeps the old `google_client_secret` enabled while the endpoint returns the new one. She warns users that logging out deletes saved Claude for Outlook conversations and writing style, then asks them to log out and sign in again. Only after that does she disable the old secret. Anyone who skipped the request is logged out by the add-in when Google refuses the old secret.